A design-tools developer named Nadia has an agent that fetches assets from an MCP server. For a binary asset, her viewer shows a short note in place of the file, and when a fetch fails it shows nothing at all.

Both cases are covered by the output of `ReadMcpResourceTool` in the Python Agent SDK. It returns a `contents` list whose items have `uri`, an optional `mimeType`, `text`, and `blobSavedTo`. The `text` field holds either text content or a note about the binary content. `blobSavedTo` is the saved file's path, present when Claude Code saved binary content to disk. A top-level `error` field is present when the server couldn't read the resource.

```python
def show(result):
    if result.get("error"):
        print("Read failed:", result["error"])
        return
    for item in result["contents"]:
        print(item["uri"], item.get("blobSavedTo") or item.get("text"))
```